Agent identity tokens in self-hosted Claude Managed Agents are short-lived JWTs that the server signs and sends with an agent's MCP calls. Two actions stop them: removing the MCP server entry from the agent, or archiving the agent. Neither action invalidates a token that has already gone out. That token keeps working until the expiry in its `exp` claim, which by default is at most 5 minutes.